Account-wide use of a customer-managed encryption key (CMEK) on Claude Platform on AWS comes from leaving just one condition on the key policy's crypto statement:

```json
"Condition": {
  "ArnLike": {
    "aws:SourceArn": "arn:aws:aws-external-anthropic:*:<AWS_ACCOUNT_ID>:workspace/*"
  }
}
```

Any workspace in that AWS account can then use the key. The sample policy is narrower: it limits encryption and decryption to workspaces named by compartment ID, and such a list has to cover each workspace where the key is already attached. Those compartment IDs go in the `StringEquals` entry, the one removed for account-wide use.